**Five mistaken assumptions about Security posture events in OCSF**

The Open Cybersecurity Schema Framework (OCSF) is an open schema for security events, and Anthropic defines a mapping from Compliance API Security posture activities to OCSF 1.6.0. Each claim below gets something wrong about it.

**"The conversion is done for us."** Applying the mapping is your pipeline's job. It belongs in the step between reading an activity and storing it.

**"`metadata.uid` means the same thing in every release."** Under 1.6.0, the mapping copies the activity's `id` into `metadata.uid` unchanged. Under OCSF 1.7.0, that attribute identifies the OCSF event itself, and `metadata.original_event_uid` is where the identifier from the originating system goes.

**"Important events deserve a higher severity."** Every mapped event carries `severity_id` `1` (Informational), whatever it reports. You express how urgent an alert is in the detection rule that raises it.

**"A `completed` attestation is a pass."** In an `org_security_control_attestation_updated` activity, `status` is the value of a person's statement about a security control. It is not the outcome of a check. The mapping sends it to `entity.data.status`, sends the earlier value in `previous_status` to `unmapped.previous_status`, and rules out `status_id` along with any pass or fail translation.

**"Either organization identifier can serve as the tenant."** The two fields have separate destinations. `organization_uuid` (for example `91012d09-e48b-438e-a489-1bebfd8fa6f9`) fills `metadata.tenant_uid`. `organization_id` (for example `org_01JuY4bkwkH1x4PodBJaWmh2`) fills `unmapped.organization_id`, inside the object that holds fields with no OCSF attribute. Both are copied without change.